Alerts monitoring is part of the `incident-investigate` skill in the claude-tag-oncall plugin for Claude Tag. It is the standing sorting layer for Slack monitoring channels where other systems post alerts. Real signal gets an investigation in its thread. Repeats, twins and storms fold into one thread. Flapping and stale alerts are flagged, but Claude never clears them. Recovery notices and feed chatter get silence.